Someone starting a protocol for a medical device with Anthropic's clinical-trial-protocol skill should have five answers ready. They need the device's official or working name; 2-3 technical sentences explaining what it is and how it works; the indication, condition or procedure it is meant for; the people who will use or benefit from it (patients, age groups, disease stage); and any unique features, novel technology or clinical concerns. These are the device questions in Step 2 of the Clinical Trial Initialization Skill in the anthropics/healthcare repository.